Marisol manages a small catering business and keeps wondering why some jobs with Claude feel like a chat over coffee while others she would rather just hand over. On Monday she talks through menu ideas for a wedding. On Friday she needs a supplier comparison assembled from a dozen files and has no wish to babysit each step.

These are two ways of working with the same Claude. Claude Chat is a conversation that she steers turn by turn, which suits the menu brainstorm. Claude Cowork is a delegation: she describes the goal, Claude works across her files and tools, and she comes back to a finished result. For the supplier comparison, she selects Cowork in the mode picker on the home page, states what the comparison should contain, and returns later to review it.